**Briefing for Security Leaders: Why Agent Security Needs Governance Policies**

*Subject:* AI governance in Anthropic's guide "Zero Trust for AI agents"

*The distinction.* Anthropic separates two kinds of safeguard. Technical controls enforce security. Governance policies determine when and how an organization uses AI. The guide observes that many organizations learn during an incident that the policies they already have offer inadequate guidance for agentic systems.

*The dependency.* In the guide's words, "Technical controls only enforce what governance defines." Where clear policies are missing, teams reach inconsistent decisions on three matters: what agents can do, what data agents can access, and who is accountable when something goes wrong.

*The particular risk.* Shadow AI is the guide's term for employees adopting LLM tools without IT awareness or approval. It is singled out because such use bypasses every control in the Zero Trust framework.

*The first step.* The guide's entry tier, called Foundation, asks for documented acceptable use and incident response policies. It lists four actions:

- Define acceptable AI use cases and prohibited activities.
- Establish incident response procedures that address agent compromise.
- Document who approves agent deployments.
- Address Shadow AI.

*The direction of travel.* Written policies and incident response procedures give an organization a baseline to build on. The guide's stated goal, as governance matures, is for policy enforcement to move out of periodic reviews and into automated checks that are embedded directly in deployment pipelines.